**Q: Our team uses Claude through a cloud provider. Any Claude Academy training for Bedrock or Google?**

Both have a dedicated course in the "Build with the API" group:

- "Claude with Amazon Bedrock": 65 lessons, 8 quizzes, 8 hr
- "Claude on Google Cloud": 66 lessons, 9 quizzes, 8.5 hr

Each offers a completion badge. The two are close in size, with the Google Cloud course having one more lesson, one more quiz and an extra half hour of listed time. Pick the one that matches the provider your team works with, and budget at least 8 hr for it, since these are among the longest courses on Claude Academy.